Being allowed under zero data retention (ZDR) does not make a Claude API feature HIPAA eligible, and three features on `/v1/messages` sit on that split. One clears tool use and thinking in real time through `context_management`. Another covers the wait tool and `status: "running"` tool results, ZDR eligible as long as no message thread is used. The third exports spans whose ZDR status follows the feature that generated them. They are context editing, async tools and OpenTelemetry export, each ZDR eligible (Legacy and the beta EFS) and none HIPAA eligible.